The Claude Agent SDK offers three ways to create subagents, the separate agent instances that a main agent spawns for focused subtasks. The programmatic way uses the `agents` parameter in the `query()` options. The filesystem-based way defines agents as markdown files in `.claude/agents/` directories. The third way relies on the built-in `general-purpose` subagent, which Claude can invoke through the Agent tool with nothing defined. For SDK applications, the programmatic way is recommended.